**Decision guide: rename, relocate or rewrite for `anthropic` Python SDK 1.x**

When a line breaks after leaving SDK 0.x, first decide which kind of edit it needs.

**Rename it when an identical replacement exists.** `anthropic.types.beta.BetaBase64PDFBlockParam` is the clear case. Its successor, `anthropic.types.beta.BetaRequestDocumentBlockParam`, is the same type, so updating the import and all references finishes the job.

**Relocate the value when its argument changed.** Raw bytes sent through `client.get`, `post`, `put`, `patch` or `delete` cannot stay in `body=`, which 1.x always encodes as JSON. Use `content=` for bytes, and for iterators that feed a streaming upload. The response type comes from `httpx2`, the `httpx` fork that 1.x is built on.

```python
client.post("/v1/example", content=b"raw payload", cast_to=httpx2.Response)
```

A JSON schema dict for structured output also moves. On `client.beta.messages.create()` it leaves `output_format` and is nested under `format` inside `output_config`:

```python
client.beta.messages.create(..., output_config={"format": {"type": "json_schema", "schema": Order.model_json_schema()}})
```

**Switch methods when a better fit is available.** If that schema is generated from a Pydantic class such as `Order`, it is usually preferable to skip the manual conversion and give the class to the beta parse helper:

```python
client.beta.messages.parse(..., output_format=Order)
```

**Rewrite when no successor exists.** `anthropic.HUMAN_PROMPT` and `anthropic.AI_PROMPT` are absent from 1.x, and no other constant takes their place. Code that refers to them has to be reworked so that it no longer depends on either name.